**An older Claude model accepted my `response_format` schema. After I switched to a newer one, the same OpenAI SDK request gets a 400. What should I look for?**

Look for custom keywords. In the OpenAI SDK compatibility layer of the Claude API, a `response_format` schema can't contain a keyword that isn't part of JSON Schema, such as `x-order`. The request returns a 400 error, except on Claude 5.5 and earlier models, which would explain why it passed before. Remove those keywords.

`nullable` is the exception, with limits. The layer accepts it on strings, numbers, booleans, arrays and enums. It returns a 400 error in three placements: on an object, next to `anyOf`, `allOf` or `$ref`, and inside `allOf`. Check each `nullable` in the schema against that list.